The "server already exists" error in Claude Code means that an MCP (Model Context Protocol) server with the same name has already been added at the same scope. A scope is the level where a server is registered, such as local, project or user. Pick another name, or delete the existing entry first:

```bash
claude mcp remove claude-code-docs
```

When the name is present at more than one scope, `remove` reports `exists in multiple scopes`. Add `--scope` to say which copy goes:

```bash
claude mcp remove claude-code-docs --scope local
```